**`caller` on a `tool_use` block (Claude Messages API)**

The optional `caller` field says what invoked a tool. `{"type": "direct"}` means the model invoked it directly. `type: "code_execution_20250825"` means a server-side tool generated the invocation, and it comes with a `tool_id` matching `^srvtoolu_[a-zA-Z0-9_]+$`. A third variant, `ServerToolCaller20260120`, has `type: "code_execution_20260120"` and a `tool_id`.

```json
{
  "type": "tool_use",
  "id": "example_id_3",
  "name": "get_weather",
  "input": {"city": "Oslo"},
  "caller": {"type": "code_execution_20250825", "tool_id": "srvtoolu_abc123"}
}
```